### When Claude Code accepts a wrong issuer or a plain HTTP token endpoint

Normally, Claude Code's v2 runtime for Model Context Protocol (MCP) servers fails an OAuth sign-in that names an unexpected issuer, and sends credentials only to HTTPS token endpoints or to `localhost`, `*.localhost`, `127.0.0.1`, or `::1`. One mode lifts those protections. In it, sign-in proceeds past an unexpected issuer, or a missing one that the server's metadata promised, and `http://` token endpoints on other hosts are allowed. That leaves you open to authorization server mix-up attacks and to unencrypted credentials. The mode is compatibility mode, enabled on v2.1.323 or later by `MCP_SDK_GENERATION=v1`; unset it once servers function without it.